A museum's kiosk developer wants visitors' science questions answered from Wolfram Alpha, with no commentary on how good the lookup results were. He has been planning to trim such remarks from replies afterward. The Claude Cookbook recipe "Using the Wolfram Alpha LLM API as a tool with Claude" (April 3, 2024) puts both instructions in the prompt that wraps the user's question. With the Anthropic Python SDK and `MODEL_NAME = "claude-haiku-5-5"`, the first request is:

```python
prompt = f"""Here is a question: {user_message}. Please use the Wolfram Alpha tool to answer it. Do not reflect on the quality of the returned search results in your response."""

message = client.messages.create(
    model=MODEL_NAME,
    max_tokens=4096,
    tools=tools,
    messages=[{"role": "user", "content": prompt}],
)
```

`user_message` holds the visitor's question, and `tools` is the list that defines the `wolfram_alpha` tool. The request sets `max_tokens` to 4096.